A spreadsheet-formula helper built on the Claude API feels sluggish, so its developer picks the smallest model first, plans to tune effort next, and leaves thinking for last. That order can miss the best setup. In a measured latency search, where many changes are weighed against each other on the project's eval (its set of scored test tasks), model, effort level and thinking setting form one space. A larger model at lower effort can beat a smaller model at higher effort on both axes, and the reverse can happen too. Fixing the model first would hide either outcome. The developer instead treats each combination of the three as a configuration and sweeps the configurations together over the same tasks, with the current setup, called the baseline, running among them.